Passages quoted in Claude API PDF citations do not always arrive as tidy strings. In the output of the Claude Cookbook's Citations notebook (Anthropic Python SDK, model `claude-sonnet-5-5`), one quote from Amazon's 2023 shareholder letter ends with a space, and another has `\r\n` breaks both mid-sentence and at its end. Before looking for a quote on a page with PyMuPDF, the notebook deletes any `\u0002` characters and trims the surrounding whitespace. The two Python methods doing this to `cited_text` are `.replace("\u0002", "")` and `.strip()`.

```python
text_to_find = citation.cited_text.replace("\u0002", "").strip()
```